**My understanding is that Claude Code checks with me before editing files. Correct?**

Correct, going by Anthropic's article on the benefits of agentic coding. It states: "You maintain full control: Claude Code asks for your approval before making any file changes." The point matters because the same article describes Claude Code as running directly in your terminal or IDE with full access to read and modify your codebase. The approval step before file changes is the reason Anthropic gives for saying that the developer stays in full control.